A cloud architect at an airline has to choose a fix for Microsoft Entra error `AADSTS9010010` on a managed MCP server in Claude Desktop. The server runs on a vendor's hostname, and several other apps use the same API.

**Registering the URL** that Claude Desktop sends as an Application ID URI requires permission to edit the API's app registration, and the URL can't end in a slash. On a domain the tenant hasn't verified, such as the vendor's, the steps move every app that uses the API to v2.0 tokens, unless one of the documented alternatives is used. Entra still refuses a token if a requested API scope belongs to a different app registration.

**Setting Omit resource parameter to On** changes nothing in Microsoft Entra ID. The token is for the API that **Scope** names, so he picks this fix and enters a scope of this server's API.